**Statistics structs of the Zoom Video SDK for Linux**

`ZoomVideoSDKSessionAudioStatisticInfo` is a statistics struct in the Zoom Video SDK for Linux with the fields `frequency`, `latency`, `Jitter`, `packetLossAvg` and `packetLossMax`. `ZoomVideoSDKSessionASVStatisticInfo` has no `frequency` but adds `frame_width`, `frame_height` and `fps` to the other four. Two smaller structs, `ZoomVideoSDKVideoStatisticInfo` and `ZoomVideoSDKShareStatisticInfo`, each hold `width`, `height`, `fps` and `bps`.

```cpp
struct ZoomVideoSDKSessionAudioStatisticInfo {
    int frequency;
    int latency;
    int Jitter;
    float packetLossAvg;
    float packetLossMax;
};

struct ZoomVideoSDKVideoStatisticInfo {
    int width;
    int height;
    int fps;
    int bps;
};
```